**I added up `len(block.thinking)` across a Claude response and logged it as thinking tokens. That's the token count, isn't it?**

It is a count of characters, not tokens. The expression measures the length of the thinking text that came back in a Claude Messages API response, and the Claude Cookbook uses it in the Anthropic Python SDK for exactly that purpose, labeling the result in characters:

```python
summary_chars = sum(
    len(block.thinking) for block in response.content if block.type == "thinking"
)
print(f"Thinking summary returned: {summary_chars} characters")
```

On Claude Sonnet 5.5 with `"display": "summarized"`, that text is only a summary of the reasoning, so its length doesn't reflect how much thinking took place either. For tokens, read `response.usage.output_tokens`, which counts the full thinking together with the final answer.